**OpEx has no unit price. How does Anthropic's finance plugin break that variance down?**

When price/volume is not applicable, the plugin's variance-analysis skill applies spend category decomposition to the gap between actual and budget operating expense. It uses six categories. Headcount-driven costs are salaries, benefits, payroll taxes and recruiting. Volume-driven costs are hosting, transaction fees, commissions and shipping. Discretionary spend covers travel, events, professional services and marketing programs. Contractual or fixed costs include rent, insurance, software licenses and subscriptions. One-time or non-recurring items are severance, legal settlements, write-offs and project costs. Timing or phasing captures spend shifted between periods vs plan. The skill says its analyses need review by qualified financial professionals before use in reporting.